**Scope of the `client_aborted` reason**

`client_aborted` applies only to assistant-role turns in a Claude Enterprise Compliance API local session transcript. As a `provenance.reason` under the type `content_unavailable`, it records that the client closed the connection or canceled the request before the response completed. The turn's response was therefore not captured, and the message has an empty `content` array. Whatever partial output had already streamed to the client is left out as well.